**Skills in a Claude Cowork plugin: what are they, and do I have to call them up myself?**

Skills are step-by-step playbooks, and Claude loads one automatically when a task matches it, so you don't need to call it up first. Anthropic's Claude Cowork product guide illustrates the idea with a "contract review" skill. Such a skill might tell Claude three things: which clauses to flag, what the team's standard fallback positions are, and how to format the redline, meaning the marked-up version of the contract. Skills are one of three components a plugin can bundle, alongside subagents and connectors.